A logistics engineer is exporting thousands of Asana tasks overnight. He needs to know how to get past the first batch of results and how fast he may send requests.

According to the asana-api skill's reference in Anthropic's claude-tag-plugins repository, Asana's collection GETs page via `limit` (1-100) plus an opaque `offset` taken from `next_page`. He passes that `offset` along to fetch the following page. Search is different, because it does not paginate.

Rate limits apply per workspace + token:

- 150/min on free
- 1500/min on paid
- 60/min for search

A cost-based limiter applies as well, so the per-minute figures are not the only ceiling that his export can hit. When a limit is exceeded, the `429` response carries a `Retry-After` header for his script to read.